In its opening lines, the `cold-start-interview` skill of the privacy-legal plugin (Anthropic's claude-for-legal GitHub repository) has Claude tell the user that it will ask to see three things: the privacy policy, the standard DPA (data processing agreement), and one PIA (privacy impact assessment) that the user thinks is good. The scripted reason follows directly: "I'll learn more from those than from anything you tell me."